**Recording, Streaming and Transcription Helpers in the Zoom Video SDK for Linux**

The Zoom Video SDK for Linux is a C++ library that exposes many of its features through helper objects obtained from the SDK object. The `video-sdk/linux` skill, part of the partner-built Zoom plugin in the anthropics/knowledge-work-plugins repository, shows three helpers that share one pattern: fetch the helper, ask whether the action can start, and only then start it.

Cloud recording saves a session to Zoom cloud. The code obtains an `IZoomVideoSDKRecordingHelper` and calls `startCloudRecording()` only when the check returns `ZoomVideoSDKErrors_Success`:

```cpp
IZoomVideoSDKRecordingHelper* rec = video_sdk_obj->getRecordingHelper();
if (rec->canStartRecording() == ZoomVideoSDKErrors_Success) {
    rec->startCloudRecording();
}
```

Live streaming sends the session to an RTMP endpoint. Its check compares against the same success value, and the start call takes three strings, which are an RTMP URL, a stream key and a broadcast URL:

```cpp
IZoomVideoSDKLiveStreamHelper* ls = video_sdk_obj->getLiveStreamHelper();
if (ls->canStartLiveStream() == ZoomVideoSDKErrors_Success) {
    ls->startLiveStream("rtmp://...", "stream-key", "broadcast-url");
}
```

Live transcription, which is real-time speech-to-text, adds a condition about roles. The session host starts and stops it, and host privilege is required, so the code tests `canStartLiveTranscription()` first. Unlike the other two checks, this result is used directly as the condition:

```cpp
IZoomVideoSDKLiveTranscriptionHelper* ltt = video_sdk_obj->getLiveTranscriptionHelper();
if (ltt->canStartLiveTranscription()) {
    ltt->startLiveTranscription();
}
```

Participants receive the transcribed text through callbacks. Each message reaches `onLiveTranscriptionMsgInfoReceived(ILiveTranscriptionMessageInfo* info)`, where `getSpeakerName()` tells who spoke and `getMessageContent()` gives the words. A second callback, `onLiveTranscriptionStatus`, reports changes of state as `ZoomVideoSDKLiveTranscription_Status_Start` or `_Stop`.